Allowing a field to be either a string or `null`, as in `"type": ["string", "null"]`, looks like a small schema change. On Claude Fable 5.2 and the other Claude 5.5-and-earlier models, including Claude Mythos Preview, it is among the costly ones for structured outputs, because type arrays and `anyOf` create exponential compilation cost. A request may contain 16 such parameters in total over all of its strict schemas. The name of this cap is "Parameters with union types."